`internal` is the storage type that detaches a customer-owned bucket from a workspace through the Admin API in Enterprise Frontier Safeguards (EFS, in beta). Apply it to every storage field that names your bucket: `safeguards_storage`, `transcripts_storage`, or both in a single request. Once both are `internal`, that workspace sends no more Transcripts or Safety Case files to the bucket. This Python `inference_data_privacy` value covers both fields and enables human review, since Anthropic can refuse a detach that leaves Anthropic Human Review off:

```python
inference_data_privacy = {
    "safeguards_storage": {"type": "internal"},
    "transcripts_storage": {"type": "internal"},
    "human_review": {"type": "enabled"},
}
```